**Showing Claude models and token counts in a tracing backend without custom mapping**

An observability backend can display the model, token counts and messages from Claude traces with no hand-written attribute mapping, provided that it understands attributes prefixed `gen_ai.`. This holds for spans from the Claude SDK and for spans from the Claude API, and switching among the official Claude SDKs leaves span names and attributes unchanged. The shared vocabulary behind this is the OpenTelemetry GenAI semantic conventions. Because Claude tracing was beta on October 13, 2026, a later version may alter names or attributes.